After being picked as a winner in a Claude referral drawing in June 2025, a retired teacher in Switzerland thought his daughter, a novelist, would get more use from the prize. Failing that, he hoped to take the cash value.

Neither was allowed in the Claude 4 Invite Sweepstakes, which Anthropic opened for entries from May 22 to June 4, 2025. The prize was a four-month subscription to the Claude Max 5x Plan, with an approximate value of $400. Winners were not permitted to transfer the prize to someone else or to substitute something else for it. There was also a limit of one prize per person, so he could not win a second subscription in a later daily drawing. As a non-paying user, he received the four months of Max 5x at no cost.